**Why each device must trust the telemetry collector's certificate**

Every device running Claude Desktop on third-party (3P) connects to the organization's OpenTelemetry collector on its own when it exports telemetry. For that reason, the TLS certificate that the collector presents has to be one that the device's operating system trusts. The requirement applies whenever the collector address, set in the `otlpEndpoint` key, begins with `https://`.